**Finding answers about the Connectors Directory**

Someone with questions about Anthropic's Connectors Directory should look in the Claude developer docs, not the Claude Help Center. A visit to the former Help Center page, https://support.claude.com/en/articles/11596036-anthropic-connectors-directory-faq, turns up a relocation message with "View the FAQ" and "Partnership FAQ" links in place of the FAQ content. The document that was relocated is the Anthropic Connectors Directory FAQ, and the Claude developer docs are now its home.